Headers are the sticking point for a developer prototyping a tide-table bot. The request body with its reply schema is ready, but he is unsure how to prove his identity from a laptop, and later from an automated test job.

A cURL call for structured outputs can send the access token from his `ant` CLI sign-in as a bearer token:

```bash
curl https://api.anthropic.com/v1/messages \
  -H "content-type: application/json" \
  -H "Authorization: Bearer $(ant auth print-credentials --access-token)" \
  -H "anthropic-version: 2026-10-21" \
  -d '{
    "model": "claude-opus-5-6",
    "max_tokens": 1024,
    "messages": [{"role": "user", "content": "Extract the harbour: tides for Whitby, please."}],
    "output_config": {
      "format": {
        "type": "json_schema",
        "schema": {
          "type": "object",
          "properties": {"harbour": {"type": "string"}},
          "required": ["harbour"],
          "additionalProperties": false
        }
      }
    }
  }'
```

The content type and `anthropic-version: 2026-10-21` headers travel alongside it. If he holds a Developer API key, he can send the key in place of the token. The test job is a different case: a workload such as a CI job uses a token from Workload Identity Federation instead of the CLI sign-in.